`{type: "agent_with_overrides", id, version?, ...}` is the third way to fill in `agent` when creating a Claude Managed Agents session, next to the ID string and the pinned object. It refers to an existing agent by `id` and replaces its `model`, `system`, `tools`, `mcp_servers` or `skills` for that one session. Supplying `version` is optional. In TypeScript:

```ts
const session = await client.beta.sessions.create({
  agent: {
    type: "agent_with_overrides",
    id: agent.id,
    version: agent.version, // optional
    system: "You review pull requests.",
  },
  environment_id: environmentId,
});
```